**Q: For model-switch hooks in Claude Code, I assumed the matcher checks the model I'm leaving. Mine isn't firing when I expect it to.**

The matcher checks the destination. `PreModelSwitch` runs before a requested model switch, and `PostModelSwitch` runs after the session's model changes. For both events, Claude Code evaluates the matcher against the canonical name of the model that the session switches to. It derives that canonical name from the `to_model` field, unlike most events, where the matcher is compared with a JSON input field directly.

Example matcher values:

- `claude-opus-5` matches that one canonical name exactly.
- `claude-opus-4-6|claude-opus-5` matches a switch to either model.
- `.*opus.*` is a regular expression that matches any canonical name containing `opus`.